The attached service account is the identity that code running on Google Cloud can use to call Claude Models on Google Cloud (Anthropic managed). The platform's beta SDK clients reach it through Application Default Credentials, which hand them a Google access token. A key file is another route, selected with the variable shown below. Service account impersonation and Google's Workload Identity Federation pass through Application Default Credentials as well, so both work. Whichever identity makes the calls needs `roles/claude.user` on the project.

```bash
export GOOGLE_APPLICATION_CREDENTIALS="<path-to-key-file>"
```